**Decision guide: shrinking an agent's context on the Claude API**

Multi-turn agents accumulate tool results. Three questions decide how to keep that growth in check.

*Might the agent still need its earlier steps?* Context editing and compaction are designed for that case, a single continuous thread of work. Context editing drops stale content and uses the beta `context-management-2025-06-27`. Compaction summarizes older turns and additionally uses the beta `compact-2026-01-12`.

*Do you need finer control over what survives and when?* Prune on the client. With jagged pruning, bulky tool results build up and are then collapsed in one pass at a natural boundary. Be careful on models with a preserved thinking check: rewriting an earlier tool result invalidates the thinking blocks after it, and the request can be rejected.

*Is the subtask self-contained, with only its result required?* Spin it off as a subagent, a separate messages loop that reports back briefly. Its call is independent, so it can name a cheaper model than the parent. It shares no cache with the parent, though, so it pays off only when its tool results are large relative to the parent's cached prompt.

The Claude Cookbook's cost optimization notebook, published August 9, 2026, measured two of these on a three-claim insurance queue with `cache_control={"type": "ephemeral"}`:

| Approach | Context behavior | Total cost | Versus unmanaged loop |
|---|---|---|---|
| Jagged pruning at claim boundaries | Dropped from about 149K to about 14K tokens, with the roughly 13K-token prefix still read from cache | $1.2820 | 29% cheaper |
| Haiku subagent for the precedents lookup | Subagent peaked near 117K input tokens, orchestrator stayed under about 18K | $0.3978 combined | 78% cheaper |

In the pruning run the ledger still occupied the main context until the first boundary. In the subagent run it never entered the orchestrator at all.